**Q: Three regions to probe, and I only need one that's up**

I assumed that once Claude writes a loop over my health-check tool, every item in the list gets called. Is that how it works?

**A:** No. With programmatic tool calling on the Claude API, Claude writes Python that runs in the code execution container and calls your tools from there. Ordinary control flow applies, so the script can `break` the moment its success condition holds:

```python
for endpoint in ["apac", "us-east", "eu-west"]:
    status = await check_health({"endpoint": endpoint})
    if status == "healthy":
        print(f"Found healthy endpoint: {endpoint}")
        break
```

If `apac` reports healthy, `check_health` is never called for the other two regions. The feature needs code execution tool version `code_execution_20260120` or later and a supported model such as `claude-opus-5-6`.